**Questions and answers: telling Claude Code's timeout messages apart**

*Which clock ran out when the Bedrock setup wizard says `Timed out after 60s waiting for AWS`?*
The limit on an AWS call during credential verification ran out, for example on the credential lookup or the identity check, and the verification step failed. The figure is 60 seconds by default and follows `CLAUDE_CODE_AWS_CHAIN_RESOLVE_TIMEOUT_MS` when that variable is set.

*Is `A request to AWS timed out. Check your network and proxy settings, then try again.` a different failure?*
It appears on the same verification step, but here one stalled request failed on its own per-request timeout.

*Why does the wizard list a model as `unreachable` with no timeout text?*
The model pin step reports those same timeouts with that label and shows neither message.

*What does `Sign-in timed out while waiting for you to continue. Try again.` refer to?*
It belongs to a Claude apps gateway sign-in. The gateway named the account, Claude Code asked you to confirm it, and the confirmation outlasted the sign-in's expiry. With no refresh token from the gateway, Claude Code saved no credential. Run `/login` again and confirm in time.

*Where does `Request timed out. Check your internet connection and proxy settings` come from?*
It is one of the lines for a TCP connection to the API that failed or never completed, as is `Unable to connect to API. Check your internet connection`. Related lines name the failure and give a code in parentheses: `Connection refused` with `ConnectionRefused`, `Can't reach the API server` with `ENOTFOUND`, `No internet route` with `EHOSTUNREACH`, `Couldn't connect through your proxy` with `ERR_PROXY_TUNNEL`, and `Connection dropped` with `ECONNRESET`.